Backstage at a community theatre, the lighting technician wants a short Python script that takes a puzzling fault, lets Claude reason about it when that helps, and shows only the advice on screen.

Adaptive thinking on the Claude API covers this. Claude determines for each request whether to think and for how long, and the request needs only `thinking={"type": "adaptive"}`. With the Anthropic Python SDK and Claude Opus 5.6:

```python
client = anthropic.Anthropic()

prompt = "Two stage lights flicker only when the fog machine runs. What is the likely cause?"

response = client.messages.create(
    model="claude-opus-5-6",
    max_tokens=16000,
    thinking={"type": "adaptive"},
    messages=[{"role": "user", "content": prompt}],
)

for block in response.content:
    if block.type == "text":
        print(block.text)
```

`response.content` holds blocks, and a thinking block may or may not be among them. The loop selects text blocks by their `type`, so the technician sees the answer in either case.